At $0.125 / MTok for batch input and $0.625 / MTok for batch output (MTok is a million tokens), one model had the lowest prices of the three that the Message Batches API supported on October 8, 2024. Anthropic called it the fastest and most cost-effective of its models and gave it a 200K context window. That model was Claude 3 Haiku.